**Two upgrades of the Anthropic Python SDK, two sets of instructions**

Devon, a contractor, inherits two services from a logistics firm. One uses a `0.x` release of the Anthropic Python SDK and must reach v1. The other is to be upgraded to version 2. He wonders whether a single set of instructions serves both jobs.

Each upgrade is documented in its own place. The migration guide kept in the `anthropics/anthropic-sdk-python` repository describes the earlier upgrade, from `0.x` to v1: the Python 3.10 minimum, the switch to `httpx2`, the removed APIs and the Bedrock changes. The upgrade to version 2 has a separate migration guide in the Claude API docs.

For the first service Devon follows the repository's guide, starting with `pip install --upgrade "anthropic>=1,<2"`. For the second he opens the Claude API docs and follows the version 2 guide there.